**Q: Arcjet is just a prompt injection detector, right?**

No, prompt injection detection is only one of four capabilities named in Arcjet's Claude marketplace listing. According to the listing, Arcjet does the following:

1. It detects prompt injection.
2. It authorizes agent tool calls.
3. It redacts sensitive data.
4. It blocks bots and abuse.

The listing presents these as parts of a runtime security platform that ships in your AI code. They take the form of real-time security building blocks that you call inside your app before an action happens.